**Q: We're about to extend terms to a new customer. Can Claude with D&B Finance Analytics tell me how much credit to give them and how risky they look?**

Both questions match uses that the D&B Finance Analytics listing in the Claude marketplace describes. To evaluate a credit recommendation, its sample prompt is: "What is the recommended credit limit for [Company Name], and what factors contributed to that recommendation?" That asks for the limit together with the reasons behind it. To assess business risk, the listing suggests: "Summarize the financial risk, payment behavior, and predictive risk indicators for [Company Name]." Replace the bracketed placeholder with your customer's name in either prompt. A D&B Finance Analytics license is required.